**What actually happens behind the scenes after I tag `@Claude` in Slack with a task?**

Every Claude Tag session, in any channel, follows the same five-step loop:

1. **The session starts.** Someone tags `@Claude` with a task that needs a working session, or a scheduled routine runs.
2. **A sandbox builds.** The thread gets its own isolated working environment.
3. **The working loop runs.** Claude works through the task with the channel's access and edits its checklist, a live task list, in place.
4. **The result lands in the thread.** It can be an answer, a doc, a chart, or a pull request.
5. **A quiet period follows.** The sandbox is released while the thread persists, and a new reply rebuilds it and starts the loop again.